When Anthropic assumes a role on a customer-held Enterprise Frontier Safeguards (EFS) S3 bucket, it must state the purpose with a fixed label. `anthropic-efs-purge` opens the media-erasure role, `anthropic-efs-verify` the verify role, `anthropic-efs-read` the read role and `anthropic-efs-ingest` the ingest role. Any of `anthropic-efs-maint-manifest`, `anthropic-efs-maint-rewrite`, `anthropic-efs-maint-reclaim` or `anthropic-efs-maint-backstop` is valid for the maintenance role. These labels are source identities, and the CloudFormation template's trust policies test them with the `sts:SourceIdentity` condition key.